**I pay for Claude Max, so I should have every artifact type, including Claude Motion. Why don't I see it?**

Max doesn't include it. Claude Motion, which is in beta, comes with the Claude Team and Enterprise plans. Pro, Max, and Ultra cover the other paid kinds of artifacts (the work Claude builds beside your chat), including Claude Sheets and Claude Whiteboards, both in beta, and Claude Data, but Motion is listed for Team and Enterprise. Being on one of those two plans may not be enough by itself either, because an owner of the organization decides which kinds of artifacts members can use.